# How to Run a Study with the Perspective AI Connector for Claude

Perspective AI is a customer research service built on AI-moderated interviews. These steps follow what its Claude marketplace listing says the connector supports.

**1. Sign in.** You need a Perspective AI account. Authentication uses OAuth, a standard way of authorizing one service to act in another. Once you are connected, Claude operates inside the workspaces that you already have access to.

**2. State the question.** Tell Claude what you need answered. From that description, Claude can design the study, write the interview guide, and set the structured fields to capture, which are the data points recorded alongside the conversation.

**3. Account for test costs.** If you run tests with AI participants, those tests use workspace credits.

**4. Choose how people will reach the study.** Claude can launch it in three ways:

- as a shareable link
- embedded in your product
- shared with invited participants

**5. Monitor it while it runs.** Ask Claude to check completion and trust scores. It can also pull an individual transcript when you want to read one interview.

**6. Analyze in place.** Claude can search across every conversation in the study and run aggregate analysis. According to the listing, none of this monitoring or analysis requires exporting anything.